**Wouldn't broad rubric lines be smarter for a Claude Managed Agents outcome? I'd like to leave the grader room for judgment.**

Broad lines work against you. In Claude Managed Agents (beta, header `managed-agents-2026-04-01`), the grader that evaluates an outcome scores every rubric criterion independently, and a vague criterion yields a noisy evaluation. Write explicit, gradeable statements instead. "The CSV contains a price column with numeric values" names something that can be checked in the file, while "The data looks good" does not. When you catch yourself writing a general impression, replace it with the concrete properties of the artifact that would have produced that impression.